**Q: I run a small darts league at my local pub and somebody told me Claude can draw up the playoff sheet for me. Is that a real thing? What would I need?**

Yes. The Claude marketplace on claude.com lists a plugin called Tournament Bracket Maker, and its listing has an "Add to Claude" button. You give Claude the teams or players who are taking part, and you get back a tournament bracket to print. For a darts league, that means naming your players and receiving a bracket you can put on paper. According to the listing, the bracket can be a knockout or a group stage with tables before it.